**Tracing where a turn changed models**

*Chasing a bug: one reply from `claude-fable-5-2`, called with the Claude API's beta `fallbacks` parameter, seems to have switched models. How do I print the handoffs in TypeScript?*

The switch points are content blocks of type `fallback`. With `fallbacks`, a request that a model declines on policy grounds is re-run on a fallback model, and each block names the model that declined and the one that continued:

```typescript
for (const block of response.content) {
  if (block.type === "fallback") {
    console.log(`${block.from.model} declined; ${block.to.model} continued`);
  }
}
```

Expect one block per model that ran and declined during this turn. Sticky turns, which sticky routing sends to a fallback model, carry no such block, so an empty log doesn't prove the requested model answered. A `fallback_message` entry in `response.usage.iterations` covers those.